An agent that runs unattended can fail to read one of its sources, and that failure should be reported as "unreadable" instead of passing for a quiet day. One Claude Managed Agents example builds this rule into its run steps, along with a bookmark for each source and a ledger that guards against repeats. It also separates memory into a read-write store for state and a read-only store for preferences. The example is Managed Agents: Daily Brief, in Anthropic's claude-quickstarts repository.